**Giving Claude several documents at once**

Comparing a project plan with its meeting notes calls for Claude to see both documents in the same conversation. That is possible as long as the files together fit within the conversation's context window, meaning the content the chat has room for. Users bring them in with Claude's Google Drive connector, choosing from recently accessed documents or pasting each document's URL.